### The deny case needs no branch

Deny is the `evaluated_permission` value on an `agent.custom_tool_use` event that requires no action from a Claude Managed Agents client. The tool is not executed and no `user.custom_tool_result` is sent, because the server answers the call itself. A Python `match` on the permission can therefore list just two cases:

```python
match event.evaluated_permission:
    case "allow":
        ...  # run the tool, send the result
    case "ask":
        ...  # send the confirmation, run only if approved
# On deny, do nothing: the server answers the call itself.
```